**Q: Which audit entry tells me that our org started letting Claude control members' screens? And does "on" mean everybody gets it?**

The Compliance API update type is `claude_computer_use_enabled` (`ClaudeComputerUseEnabled`), found in the `updates` array of a `ClaudeOrganizationSettingsUpdated` activity from `GET /v1/compliance/activities`. It records a change to the organization's "Computer use" setting. That setting decides whether members may let Claude see the screen and use the mouse and keyboard of their own computer, but it covers only members whose role allows it, so turning it on does not reach everyone automatically. The `current_value` is a boolean that gives the setting immediately after the change, and it is always set. The `previous_value` is a boolean or null.